Mobile ad destinations, promise match and conversion friction are three review subjects grouped under a single skill in the Reddit Ads Optimizer – Automations.app plugin for Claude. The plugin's listing in the Claude marketplace on claude.com gives these three as the skill's job and describes the plugin's skills as read-only. A user looking for this review would use reddit-ads-landing-page.